Marco manages a customer support team at a software company on Claude Enterprise. The team's custom role has its own starting model, and he wants agents to be able to pick a higher effort level on it than the company-wide limit allows. He asked the Owner to raise the team's ceiling above that limit.

That isn't possible. An effort cap is the highest effort level a member can select for a model. A custom role can't set an effort cap higher than the organization's cap for that same model. Giving the role its own default model doesn't remove limits either: if the role has an effort cap for that model, the cap still applies to its members. For Marco's agents to go higher, the organization's cap for the model would have to allow it, and the role's own cap, if any, would too.